A newly promoted regional sales director found that whenever she prepared well for customer meetings, her report to the executives slipped, and long-range planning never happened at all. Travis Bryant, Head of US Mid-Market GTM at Anthropic, describes a similar load in his claude.com article on running a 4,000-account book with Claude Cowork. He sorts his work into three cadences. The daily one is customer call prep. The weekly one is the forecast rollup to Anthropic's sales leadership. The quarterly one is territory and prospect-list work across all 4,000 accounts. Bryant says each is a lot of work on its own and that doing all three well used to be impossible. He now runs tasks from all three through Claude Cowork, which he says handles the data assembly and reformatting, leaving him more time for customer conversations and strategic decisions.